**Turning on stale thinking-block checks for an older account**

An account opened before August 31, 2026 doesn't enforce by default that replayed Claude Sonnet 5.5 thinking blocks match their conversation prefix (system prompt, `tools` array, earlier messages). To enable enforcement on the Claude API, first choose a response to mismatches: rejecting the request with `"error"` or removing the outdated block with `"drop_block"`. Put that choice in `thinking.block_binding.prefix_mismatch_behavior` and send the `thinking-binding-controls-2026-08-01` beta header with it. A Python SDK example, where `tools` and `messages` are your own:

```python
client.beta.messages.create(
    model="claude-sonnet-5-5",
    max_tokens=16000,
    thinking={"type": "adaptive",
              "block_binding": {"prefix_mismatch_behavior": "drop_block"}},
    tools=tools,
    betas=["thinking-binding-controls-2026-08-01"],
    messages=messages,
)
```